Cloud choice is still open for a new maintenance-log summarizer at an elevator service company. The lead developer wants to know where the company can prove that an account is its own, so that approved Anthropic programs can apply there.

Linked cloud accounts are available on three clouds: AWS, Google Cloud, and Microsoft Azure. The links differ in reach. An AWS account link covers two platforms, Amazon Bedrock and Claude Platform on AWS. A Google Cloud project link also covers two, the Anthropic managed and Google managed forms of Claude Models on Google Cloud. Azure stands alone with one: a subscription link covers only Claude in Microsoft Foundry.

Whichever cloud wins, the developer enters the account's ID in Anthropic's Verification Portal and an admin runs the setup. The default limit is 10 linked accounts on each cloud, shared by organizations that are linked together in the portal.